**Q: We built a small internal tool as a Claude desktop extension. Can our company hand it out to staff and also control what else people install?**

Yes, on Team and Enterprise plans. A desktop extension is a local MCP server, packaged with MCPB (MCP Bundles), that runs on the user's device inside the Claude desktop app. An organization on either plan can upload its own extensions, and members then install them from the extension directory through **Browse extensions**. The organization can also limit which extensions members are allowed to install, or turn extensions off entirely. When extensions are turned off, **Extensions** doesn't appear in members' settings at all. Members need to be signed in to claude.ai in the desktop app to install an extension.